Jonas, a contractor on a client's managed laptop, writes a Claude Code plugin that points the tool at a different configuration folder so that he can keep a separate setup. The plugin's write is refused.

He has hit a variable that Claude Code's built-in sec-default mod pins at the `env.set` event, so a plugin a person installed cannot set or unset it. Nine variables are always pinned, on every build, because they move where policy and sign-in are read from or how policy's tiers compose:

- `CLAUDE_CODE_MANAGED_SETTINGS_PATH`
- `CLAUDE_CODE_REMOTE_SETTINGS_PATH`
- `CLAUDE_CODE_MOCK_REMOTE_SETTINGS`
- `CLAUDE_CODE_DISABLE_ADMIN_ENV_UNION`
- `CLAUDE_CONFIG_DIR`
- `CLAUDE_SECURESTORAGE_CONFIG_DIR`
- `USE_LOCAL_OAUTH`
- `USE_STAGING_OAUTH`
- `CLAUDE_LOCAL_OAUTH_API_BASE`

Jonas's plugin tried `CLAUDE_CONFIG_DIR`. These nine stay pinned whether or not the organization's managed settings mention them in `env`.